A real estate agent tries an AI tool for client emails and dislikes the results: the drafts run long and sound less direct than she does. She wonders whether to give up or keep adjusting.

Jared Sires hit the same problem while building CLAFTS, his Gmail application at Anthropic that uses the Claude API to draft customer replies. Anthropic's June 5, 2026 article, which does not name the model version he used, reports that out of the box the writing tended to be longer and heavier on hedging phrases. His fix was to rework the system prompt, the standing instructions given to the model, until the drafts matched his own style. It took many passes. "I've probably gone through hundreds of iterations with CLAFTS in the system prompt to generate different pieces of writing for me," he said.